Every Monday, Oskar wants Claude to review his open-source library for outdated code. His workaround is to leave his desktop computer on over the weekend and type the same request when he remembers.

Claude Code cloud scheduled tasks suit this recurring job. They cover scheduled runs and triggered runs, and each run executes as a cloud session, meaning a Claude Code session on cloud infrastructure. His own computer isn't what does the work.

Because each run is a cloud session, the general rules for cloud sessions apply. It runs in a cloud environment, the saved configuration for network access, environment variables, and setup scripts. It counts toward his plan's usage limits, with no separate charge for the cloud VM. Oskar's Max plan qualifies, as do Pro, Ultra, and Team plans and Enterprise seats that include Claude Code.